Real-creator authenticity is what sells some UGC (user-generated-content) ads, and for those ads the choice of prompt style matters. Asking the image model to compose a new frame counts as "the regression", while asking it to modify the creator's own photo, the edit-style approach, is the correct default. This judgment belongs to the avatar reference of the QuickDesign skill, found in the GitHub repository anthropics/claude-plugins-community.